**`ant apply` for Claude Managed Agents definitions**

`ant apply` is a command of the `ant` CLI that syncs agent and environment definitions kept as files. The recommended practice for Claude Managed Agents is to define both agents and environments in version-controlled files and sync them with this command. SDK calls that create the same resources, such as `client.beta.agents.create` and `client.beta.environments.create` in Ruby, are for cases where provisioning has to happen programmatically.